**`uint32_t`, `AudioType` and abstract class errors in Zoom Meeting SDK builds**

`uint32_t` and `AudioType` errors are one of two build problems that the partner-built Zoom plugin's skill for the Zoom Meeting SDK for Windows addresses in its common issues table; it says they are fixed by correcting the include order. The second is the abstract class error. For that one, the skill's solution is to implement all virtual methods of the interface that the class derives from.